To save effort, a developer proposes keeping one lookup table of document references for a whole conversation with CAISey, CAIS's assistant, keyed by each reference's identifier and reused across answers. The rules in Anthropic's Claude for Financial Advisors plugin point the other way.

The file `providers/cais/ask-caisey.md` tells Claude to take a citation entry from the answer the value came from, never from another answer's `citations` list. Its reason is an observed case: one `citation_id` has pointed at two different pages in two answers. A shared table keyed on `citation_id` could therefore attach the wrong page to a value. If a NAV comes from the opening answer and a redemption term from the follow-up, the NAV's `file_name`, `page_numbers` and `citation_id` come from the opening answer's list, and the term's come from the follow-up's list.